**Provisional and indicative**

"Provisional" and "indicative" are the two thin-evidence labels in a measured latency search, which compares many speed changes to a Claude API workload on an eval. "Provisional" attaches to one of the search's chosen results when it has had fewer than three full passes over the eval. "Indicative" attaches to a configuration (a pairing of model, effort and thinking settings) that is neither a result nor the baseline and was left at one pass, which is permitted for such configurations.